An insurance claims bot summarizes old turns to keep conversations short, and its developer wants to send `"drop_block"` so that Claude reads the kept turns without their outdated thinking. The company's API gateway, however, lets through only the fields and header values that someone has registered, and the option never reaches the Claude API.

Two registrations are needed. The first is the request field `thinking.block_binding`. The second is a beta value in the `anthropic-beta` header:

```
anthropic-beta: thinking-binding-controls-2026-08-01
```

Without both, nobody behind the gateway can choose `"drop_block"`. Registering only the field is a trap: a request that carries the setting after losing the beta header gets a 400 error.

This matters on Claude models with preserved thinking, such as Claude Sonnet 5.6, where a kept turn's thinking fails the prefix check once the messages before it have been summarized away.